**The lead agent as the hub of information flow**

The lead agent sits at the center of the Claude Managed Agents (beta) design that splits reading from acting. It reads your message and the replies of the other two agents, and it gives each a task. The fetcher reads webpages and search results, then sends back short results in a format requested in its system prompt. The writer reads the lead's task and returns its result. Since the lead can forward text that originated on untrusted pages, keep the writer's tools on the `auto` or `always_ask` permission policy.